An organization's telemetry destination can be tested from Go by posting to the `/test` path beneath it: POST /v1/organizations/telemetry_destinations/{destination_id}/test. The reply is a dedicated `anthropic.BetaTelemetryDestinationTestResponse` value instead of the destination object itself. The Anthropic Go SDK provides this beta operation as the `Test` method on `client.Beta.Organization.TelemetryDestinations`, which is addressed by the destination's ID:

```go
client.Beta.Organization.TelemetryDestinations.Test(ctx context.Context, destinationID string, body anthropic.BetaOrganizationTelemetryDestinationTestParams) (*anthropic.BetaTelemetryDestinationTestResponse, error)
```